"Next handler" has two meanings in an Anthropic SDK middleware chain, depending on position. Middleware are functions that run around each request attempt, and each receives a next handler as a parameter. For every middleware but the last, the next handler is the middleware that follows. For the last one, the next handler sends the request with the HTTP client. The response then returns through the middleware in reverse order to the SDK. Application code receives the result only after the last attempt.